A single listed server is enough to end the default egress rule that allows pods in the release's namespace, when a Claude Enterprise MCP tunnel uses the Helm chart's egress policy. From then on, MCP servers in that namespace need entries like all the others. Behind a forward proxy, the proxy's IP ranges and port go in `anthropic`:

```yaml
networkPolicy:
  egress:
    enabled: true
    anthropic: {port: 3128, cidrs: [10.20.0.15/32]}
    mcpServers:
      - {labels: {app: docs-mcp}, namespace: docs, port: 8080}
      - {cidr: 10.0.12.7/32, port: 9000}
```

The server list is `mcpServers`. Installs that don't use the egress policy leave out the whole `networkPolicy` key.